**Size errors of the Files API at a glance**

File too large, Storage limit exceeded and Exceeds context window size are the Files API's three size-related errors:

| Error | Status | Trigger |
| --- | --- | --- |
| File too large | 413 | One file is over 500 MB |
| Storage limit exceeded | 400 | The organization has reached 1 TB of storage |
| Exceeds context window size | 400 | The file is larger than the context window |

The last one can hit a file that fits the upload limit, such as a 500 MB plain text file used in a `/v1/messages` request.